# Decision guide: collecting client input before or during an MCP task

A Model Context Protocol (MCP) server whose tool needs input from the client has two points at which to ask. This guide follows SEP-2663, the Tasks Extension proposal created 2026-04-27, which is Final and kept for the historical record; the current specification is the authority.

**Input that is needed before the work can start.** Use Multi Round-Trip Requests (MRTR, SEP-2322). A `tools/call` that supports both MRTR and tasks may run one or more `InputRequiredResult` exchanges to collect input synchronously, then return a `CreateTaskResult` that moves execution to the asynchronous side.

**Input that the running task turns out to need.** Use the task's own `inputRequests`. The client submits its answers with `tasks/update`, which returns an acknowledgment with no `Task` inside, and then calls `tasks/get` to see the resulting state. Budget one extra round trip for each round of input. Tasks that make no request to the client incur none.

**Input at both points.** The two mechanisms can be combined in that order, MRTR first and the task second.

| Concern | How the design handles it |
| - | - |
| How the client tells the modes apart | Every response carries its own `resultType`, and the client switches on the value it gets |
| State between modes | The client keeps none |
| Advance notice of a task | None is given; the client does not know beforehand that the server will create one |
| Shared field names | The flows keep separate state despite them |
| Key uniqueness | A task's `inputRequests` keys are unique for that task's lifetime, a scope that excludes the earlier MRTR phase |
| Deduplication across flows | Clients do not need it |